A retry built by copying a refused Claude API request body gets some freedom and one required deletion. Under the fallback credit beta, where the refusal's token is redeemed on another model, the copy may name a new `model`, set another `max_tokens`, or carry different `stop_sequences`, `stream`, `metadata` or `service_tier` values without losing the match. What the copy can't carry over is `fallbacks`, which has to come out before the retry is sent.